**Worked example: porting the `review` role into in-house provisioning**

A platform team provisions AWS resources with neither CloudFormation nor Terraform, so it must create Anthropic's access roles by hand for Enterprise Frontier Safeguards (EFS) customer-owned storage on Amazon S3. EFS is in beta. This example follows one role from start to finish.

**Name.** In the Claude Console's **Connect storage** dialog, at the **Create in AWS** step, the team downloads the CloudFormation template and selects **Your own tooling**. That option lists the role ARNs and the external ID. The team takes the name from the ARN exactly, in this shape:

```
anthropic-efs-<RoleDigest>-review
```

**Trust policy.** The team copies the template's trust policy whole. It admits roles in Anthropic's account `804820989669` whose names start with `anthropic-review-broker-`, while the other six roles admit `anthropic-storage-broker-` names. It also requires membership in Anthropic's AWS organization, the customer's external ID, and a source identity from the role's permitted set. The team fills in the external ID that **Your own tooling** displays and edits nothing more.

**Permissions.** These come from `ReviewRolePolicy` in the template. The `transcripts` role is handled the same way, from `TranscriptsRolePolicy`. Wherever the template uses a reference, the team substitutes its own value, including the region and the KMS key's ARN.

**Comparison.** A second engineer checks the finished role against the template line by line. A passing **Test setup** can't replace this check, because the test doesn't read a role's trust policy or permissions.

The team then repeats the sequence until every listed ARN has a matching role.